Two Windows paths that differ only in drive-letter case count as one path in Claude Code from release 2.1.111, which also anchored permission rules with drive-letter paths correctly at the root. A separate Windows fix in that release concerned environment files that had been doing nothing on the platform and now apply. These are the SessionStart hook environment files and `CLAUDE_ENV_FILE`.